Turning a 3D design from Claude into a physical object starts with the parts and step-by-step instructions that the user receives. 3D printing is not the only route, since Anthropic says Claude can help with building in other materials too, and that help includes printable templates. Within Claude 3D Builds, announced in beta on Dec 21, 2026, this stage is called "Build it."